# Worked example: a new Workspace on Claude Platform on AWS

Priya's platform team uses Claude Platform on AWS and wants a Workspace for production. On this platform, Create Workspace lives at a regional `aws-external-anthropic` host, and requests are signed with AWS SigV4. She runs:

```bash
curl https://aws-external-anthropic.$AWS_REGION.api.aws/v1/organizations/workspaces \
    -H 'Content-Type: application/json' \
    -H 'anthropic-version: 2026-10-21' \
    --aws-sigv4 "aws:amz:$AWS_REGION:aws-external-anthropic" \
    --user "$AWS_ACCESS_KEY_ID:$AWS_SECRET_ACCESS_KEY" \
    -H "x-amz-security-token: $AWS_SESSION_TOKEN" \
    -H "anthropic-workspace-id: $ANTHROPIC_AWS_WORKSPACE_ID" \
    -d '{
          "name": "Workspace Name",
          "tags": {
            "env": "prod",
            "team": "platform"
          }
        }'
```

HTTP 200 comes back with an object marked `"type": "workspace"`. She records the `id` (`wrkspc_01AbCdEfGhJkLmNpQrStUvWx`) and sees her `name` and `tags` next to `created_at`, `archived_at`, `compartment_id`, `data_residency`, `display_color`, `external_key_id` and `user_profile_id`.

For a second Workspace she names External Storage, the organization's own storage, in `inference_data_privacy`, and adds `efs-2026-10-01` to the `anthropic-beta` header as that field requires. She identifies her AWS storage by its `estrg_` ID and receives HTTP 400 with `invalid_storage_arn`. On Claude Platform on AWS, that code covers two mistakes: an ID that is neither a bucket ARN nor an `estrg_` ID, and an `estrg_` ID that belongs to AWS storage. AWS storage goes by its bucket ARN, `arn:<partition>:s3:::<bucket_name>`, and responses return that ARN as the storage's `id`.

With the ARN in place, her next attempt returns another 400, `storage_verification_failed`. The storage failed verification and the request changed nothing, so she fixes the items listed in `failed_checks` before sending it again.